The Databricks AI Search Server connector gives Claude semantic search over an organization's indexed documents and datasets. It relies on AI Search indexes, a Databricks feature formerly called Vector Search. With these indexes, Claude finds content by meaning, so a conceptually similar passage can turn up even when its exact keywords differ from the query. The connector is particularly useful for contracts, research reports, customer feedback and technical documentation, where one concept may be worded in several ways.